Minutes after a rollback, the developer of a museum audio-guide chatbot saw something odd in the logs. The bot runs on Claude Sonnet 4.6 with a long prompt describing every exhibit, and that prompt was normally served from cache. He had changed only how the model reasons, yet the next request got no cache hit.

That miss is expected on the Claude API. The thinking settings are part of the cached prompt, so changing them means the request no longer matches what was cached. His change, in Anthropic Python SDK terms, replaced adaptive thinking, `thinking={"type": "adaptive"}`, with extended thinking and its fixed budget, `thinking={"type": "enabled", "budget_tokens": 10000}`. On Claude Sonnet 4.6 and Claude Opus 4.6, the first request after restoring `budget_tokens` misses the prompt cache. Moving the other way, from a budget to adaptive thinking, also costs a miss on the first request.